**No repository, no contract list. Anything the integration-management skill can still do?**

There is a fallback. The corporate-legal plugin's integration-management skill, in Anthropic's claude-for-legal repository, has a third route in `--contracts` mode for the case where neither a connected repository nor an uploaded list exists. It tells Claude to go to the purchase agreement that was uploaded during `--init` and read the Material Contracts schedule in its disclosure schedules.

That schedule yields only the minimum list: who the parties are and what type each contract is. The assignment clauses have to be reviewed manually.